# Skills in Claude Code 2.1.0 to 2.1.3

Claude Code, Anthropic's agentic coding tool for the terminal, reworked its skills across the early 2.1 releases. Skills live in `~/.claude/skills` or `.claude/skills`, and they declare options in frontmatter, the block of fields at the head of the file.

**Loading and visibility.** Version 2.1.0 introduced automatic hot-reload. A skill created or edited in either directory became available at once, with no session restart. Skills from `/skills/` directories also began to appear in the slash command menu by default, and an author could opt out with `user-invocable: false`.

**Execution.** The same release let a skill or slash command run in a forked sub-agent context through `context: fork`. A separate `agent` field specified the agent type that executes the skill, and `allowed-tools` began to accept YAML-style lists. This frontmatter forks a skill and keeps it out of the menu:

```yaml
context: fork
user-invocable: false
```

**Hooks.** Version 2.1.0 also allowed hooks, which are handlers tied to named events such as PreToolUse, to be declared in skill and slash command frontmatter. Agent frontmatter gained them too, with PreToolUse, PostToolUse and Stop hooks scoped to the agent's lifecycle. Hooks gained a `once: true` config, and plugins, which until then supported only command hooks, could supply prompt and agent hook types.

**The merge.** In 2.1.3, slash commands and skills were merged. The changelog describes this as "simplifying the mental model with no change in behavior". That release also placed a toggle in `/config` for choosing the `stable` or `latest` release channel.